**Worked example: matching a morning's chores to Airmail MCP tools**

Suppose a person uses Airmail, the macOS email client, and has connected it to Claude through Airmail MCP. That connection lets Claude read, search, compose and organize email, manage calendars and reminders, and search contacts. The MCP server provides named tools, and the person's chores can be lined up against those names.

1. The day starts with bringing the inbox up to date. The matching tool name is `refresh_inbox`.
2. Finished threads need to be put away, which corresponds to `archive_messages`. Marking messages has its own tool, `mark_messages`.
3. Some receipts belong in another place. Airmail MCP lists both `move_messages` and `copy_messages`, along with `add_to_list`.
4. One email can wait until later, and `snooze_messages` is the tool named for that.
5. Unwanted mail has to go. Three names relate to removal: `trash_messages`, `delete_messages` and `empty_folder`.
6. Before replying to a meeting request, the person wants to see the schedule. The calendar tools include `list_calendars` and `list_events`.

Steps 1 through 5 touch all ten of the message-handling tools named here, and step 6 moves from email to calendars within the same connection. This morning leaves several listed tools unused, among them `manage_capabilities`, `start_convo` and `share_icloud`, which are also part of the Airmail MCP server's tool list.